The Orientation lesson of Claude 101, a course on Claude Academy about Anthropic's AI assistant Claude, takes about 5 minutes and includes a 3-minute welcome video. It has two objectives. By the end, learners should be able to explain how the course can help them do more with Claude, and to set a goal for what they want to do with Claude.